Skipping the up-front thinking step on Claude Sonnet 5.5 takes an explicit request setting, since the model otherwise thinks adaptively, choosing its own amount of thinking under the guidance of effort. Asking for the type `"disabled"` will not work and produces a 400 error. What does work is keeping effort at `high` or lower and sending the model's lowest thinking setting, whose type is named `between_tools`:

```
thinking: {type: "between_tools"}
```